The Chargebee plugin for Claude offers three subscription lookup tools and one payment intent tool:

```
subscription_lookup-retrieve_subscription_tool
subscription_lookup-list_subscriptions_for_customer_tool
subscription_lookup-list_subscriptions_tool
payment_intent_lookup-retrieve_payment_intent_tool
```

The names of the subscription tools point to retrieving a subscription, listing subscriptions for a customer, and listing subscriptions. The payment intent group in the plugin's Claude marketplace listing consists of that single retrieval tool.